**Meaning, consistency and explanation in content moderation with Claude**

Moderating user-generated content is largely a problem of interpretation. Consider two comments posted to a social media platform. One reads, "This movie was great, I really enjoyed it. The main actor really killed it!" The other reads, "Delete this post now or you better hide. I am coming after you and your family." The first contains a violent-sounding word used as a metaphor and should be left alone. The second names no violent act outright and should nevertheless be flagged.

Traditional ML techniques, including bag-of-words models and simple pattern matching, often have difficulty capturing tone, intent and context, which are exactly what separate these comments. Human moderators excel at semantic meaning, but their reviews take time. Claude, a large language model, addresses both needs: it understands meaning and delivers decisions quickly.

Consistency is a second requirement. Biased or inconsistent rulings can undermine user trust. Claude's advanced reasoning lets it interpret complex moderation guidelines and apply them uniformly, which helps ensure that all content receives fair treatment and lowers that risk.

A third requirement is interpretability, the ability to say why a decision was made. Where a platform wants to give users or regulators clear explanations, Claude can write detailed and coherent justifications. Such transparency matters for building trust and for accountability in moderation practice.

Interpretation also extends beyond words. Claude is multimodal: it analyzes and interprets both text and images. That makes it useful for comprehensive moderation in settings where different media types have to be evaluated together.